`kubectl -n mcp-tunnel get secrets` lists the credentials to delete for a removed Helm install of a Claude Enterprise MCP tunnel. Look for `mcp-tunnel` (certificate authority (CA) and server certificate, stored by setup), `tunnel-connect` (connect token), `tunnel-setup` (setup token), `tunnel-ca` (your own CA) and `tunnel-tls` (your own server certificate). A name changes when you replace a connect token or your own CA, so edit this command to name each Secret that you found:

```bash
kubectl -n mcp-tunnel delete secret mcp-tunnel tunnel-connect
```